**Decision guide: which auth mode can be listed in the Claude connector directory?**

This guide follows `directory-checklist.md`, a reference file of the `build-mcp-app` skill in the `mcp-server-dev` plugin (repository anthropics/claude-plugins-official). The file is a pre-flight list for developers about to submit a remote MCP app, meaning a remote MCP server with interactive in-chat widgets, to the Claude connector directory. It treats every item as a hard review criterion, and auth is one of them.

**Does the server use a static bearer token?** If so, it is not ready to submit. According to the checklist, static bearer tokens are for private deployments only and block listing.

**Does the server use OAuth?** That meets the auth requirement when the flow is DCR or CIMD, the two OAuth variants the checklist names.

**Does the server serve public data?** In that case `none`, the authless mode, is valid. An authless server may still depend on an upstream API that needs a key, and the checklist's arrangement is that the server itself holds any such upstream API keys.

**Is the authless endpoint already public?** The checklist then sends the developer to another reference file in the same skill, `abuse-protection.md`, for guidance on rate limits and IP tiering.

| Auth mode | Status for the directory |
|---|---|
| OAuth (DCR or CIMD) | Accepted |
| `none` (authless) | Accepted; valid for public-data servers |
| Static bearer token | Private deployment only; blocks listing |